**Is there a quick way, from inside a Claude Code session, to see which proxy it uses? Also, I set a client certificate and can't see it listed anywhere.**

Type `/status` in an interactive Claude Code session. The **Proxy** row displays the active proxy URL, and when the value can't be parsed, the row marks it as invalid and ignored.

Your missing certificate is meaningful. The **mTLS client cert** and **mTLS client key** rows, which report the files used for mutual TLS authentication, show up only if those files loaded. If you configured them and a row is absent, the load failed. The reason is recorded in the debug log, so start Claude Code with `claude --debug` and read `~/.claude/debug/<session-id>.txt`.